**I've run risk operations for years, and inconsistent decisions between systems are my usual headache. What does Dun & Bradstreet say underpins its D&B Risk Analytics plugin for Claude on that front?**

Dun & Bradstreet points to two ingredients in its Claude marketplace listing for D&B Risk Analytics. The first is verified risk data anchored in the D‑U‑N‑S® Number, which the company describes as the global standard business identifier. The second is policy-driven logic. Together, the listing says, these provide the foundation for "consistent decisioning across systems of record and scalable risk operations in regulated environments." That description is Dun & Bradstreet's own claim about its plugin.